A file such as `my-skill.skill` takes its name from the Claude skill it holds. Inside are all the skill's files, with the directory structure kept in the proper form for distribution. It comes into existence only when automatic validation of the skill succeeds, as the result of this command:

```bash
scripts/package_skill.py <path/to/skill-folder>
```

The command runs `package_skill.py`, the packaging tool in Step 5 of the skill-creator skill, which Anthropic publishes in the GitHub repository anthropics/financial-services.